**Both kinds of system instruction in a single request: allowed?**

*I've always believed a Claude Messages API call gets exactly one system prompt. A colleague's Python code sets `system=` and also has a `system` role inside `messages`. Is that a bug?*

It is valid on models that support mid-conversation system messages, such as Claude Opus 5.6. The top-level field holds instructions for the entire conversation. The entry in `messages` applies from its position onward, and if the two conflict, it wins for the turns after it.

```python
client = anthropic.Anthropic()

response = client.messages.create(
    model="claude-opus-5-6",
    max_tokens=1024,
    system="You are a writing tutor. Keep feedback to two sentences.",
    messages=[
        {"role": "user", "content": "Critique this opener: The storm came without warning."},
        {"role": "system", "content": "Feedback may now run to a full paragraph."},
    ],
)
```

Here the paragraph allowance takes precedence over the two-sentence limit.